A key's prefix tells which of two accepted credentials it is, but the prefix alone does not grant access to organization activity in Anthropic's Compliance API. A string starting with `sk-ant-api01-` matches the form of a Compliance Access Key, and one starting with `sk-ant-admin01-` is an Admin API key. Either kind can query the Activity Feed once it holds the required scope, `read:compliance_activities`.